Getting a Zoom Video SDK for Windows project to build and run comes down to four actions. All 80+ delegate methods of `IZoomVideoSDKDelegate` need an implementation, the SDK's DLLs must be copied to the output directory, and `sdk.lib` has to be linked. The includes also follow a fixed order, with `<windows.h>` at the top, `<cstdint>` next and the SDK headers after those two. These four points form the closing TL;DR of the Windows build errors guide in the partner-built Zoom plugin, hosted in the anthropics/knowledge-work-plugins repository.